**Long-running agent, one-hour token: how does that work?**

*Some of our agent jobs run most of a day, billed to a Linked billing customer. The access token lasts an hour at most.*

Keep the credentials file current and the job continues. Write the customer's access token to `credentials/customer.json` in the sandbox's configuration directory before the agent starts. Each time your back end refreshes the tokens, write the new access token to that file right away. The Anthropic SDK picks up each new token while running, with no restart.

Promptness matters because the earlier access token stops working within a few minutes of a refresh. Update `expires_at`, the expiry time in Unix seconds, along with the token. Linked billing is part of the Claude Platform OAuth beta.